**Q: I figured I could script my channel tests by running `claude -p` with the development channels flag. Claude Code starts fine but my channel never shows up. Bug?**

That's the expected behavior. `--dangerously-load-development-channels`, the flag that lets a custom channel bypass the allowlist during the Claude Code channels research preview, depends on a confirmation prompt, and Claude Code can show that prompt only in an interactive session. When you pass the flag in non-interactive mode with `-p`, Claude Code ignores it and the channel doesn't register. The same thing happens if you pass it through the Agent SDK.

Start an interactive session instead and accept the prompt:

```bash
claude --dangerously-load-development-channels server:webhook
```

Your channel, the MCP server that pushes events into the session, can then register, provided the `channelsEnabled` organization policy allows channels.